# How to review managed settings for Claude Code 2.1.326

Administrators who deploy settings for Claude Code can work through these steps against the changes released in 2.1.326 on November 16, 2026. On any machine, this command prints the installed version:

```bash
claude --version
```

1. **Open your `autoMode.environment` list.** Look for the entry `"$defaults"`. The release made a managed list without it replace all built-in entries in Claude Desktop and Agent SDK apps too. Either add `"$defaults"` or copy the sensitive-target entries into your list.

2. **Plan restarts around `managed-mcp.json`.** A copy of this file added while a session is running was changed so that it may apply at the next check. Have people restart open sessions so that it applies in full.

3. **Move values that runners need.** Self-hosted runners under `--trust-workspace false` began ignoring more repository settings. Put such values in user or managed settings.

4. **List the home folders that sandboxed commands write to.** On macOS, Linux and WSL, commands in the sandbox lost default write access to some sensitive home folders. Some of these, though not necessarily all, can be allowed with `sandbox.filesystem.allowWrite` in user or managed settings.

5. **Decide on auto mode if the organization has the Claude Code + Cowork HIPAA configuration.** Its terminal and VS Code sessions began starting in auto mode by default, and `disableAutoMode` turns that off. If auto mode stays on, note that the server-side classifier started checking actions on direct Anthropic API connections, as it does for other organizations.